To decide whether extra speed is affordable in a Claude API application, start with today's cost per task. Next to it goes the additional amount the candidate change would bring, and the pair is read against the user's cost limit. If that limit is already set, the `/claude-api latency-optimize` workflow asks nothing further and reports whether the option fits, along with its price. This comparison is applied to paid levers, a group that includes hedged requests and fast mode.